**Reading agent configuration changes in the Compliance API**

The Compliance API's activity feed, served at `GET /v1/compliance/activities`, records each change to a Claude Code agent's configuration as a `ccr_agent_updated` activity. The `agent_id` field says which agent changed, with a value like "cagt_01HX...". The `updated_fields` array names the configuration fields the update included, for example "display_name", "system_prompt_addendum" or "guest_policy".

One entry in that array, "is_virtual", marks a change of state. It appears when the update was the first administrator action on an auto-provisioned agent, which promotes the agent to a configured one. The change is durable even if the update supplied no other field, so the feed can contain an activity whose `updated_fields` is exactly `["is_virtual"]`. Two actions produce it: an update request that targets the agent, and binding an agent proxy profile to the agent.

Repository changes come with their resulting values. When an update changes the agent's default repositories, "default_source_urls" appears in `updated_fields` and the `default_source_urls` array holds the URLs as they stand afterwards. The array is populated in no other case. Each URL is cut down to scheme, host and path, so credentials and query parameters never appear. The array stops at 100 entries, and the boolean `default_source_urls_truncated` indicates that more were granted.

An empty array needs two checks before it can be read as a removal. All default repositories were removed when "default_source_urls" is listed in `updated_fields` and `omitted_source_url_count` is 0. This abridged activity meets both conditions:

```json
{
  "type": "ccr_agent_updated",
  "agent_id": "cagt_01HX...",
  "updated_fields": ["default_source_urls"],
  "default_source_urls": [],
  "default_source_urls_truncated": false,
  "omitted_source_url_count": 0
}
```